Developers at a game studio kept losing coding sessions when their company gateway went quiet, so the IT lead pushed the wait time to its maximum of 1,800 seconds. Sessions on the Code tab still ended after about a quarter of an hour without a response.

That result is expected in Claude Desktop on 3P. The key the lead changed, `inferenceStreamIdleTimeoutSec` (**Stream idle timeout**), sets extra seconds to wait for model output on a stream that sends only keep-alive pings. It accepts 300 to 1,800, but the Code tab has its own limit: 16 minutes of silence ends the session. Any value above 900 therefore has no further effect on that tab.

For Code tab users, 900 is the highest useful value. The key works with the Gateway provider only, defaults to 300 and is available since version 1.44121.1.